**Hearing when your KMS refuses a key, and when it works again**

Anthropic can send an event when your key management service (KMS) keeps refusing a customer-managed encryption key, and another when the key recovers. To get both, register a URL with organization webhooks (Claude API, beta) from Python:

```python
import anthropic

client = anthropic.Anthropic()

key_endpoint = client.beta.organization.webhooks.create(
    url="https://example.com/anthropic-webhooks",
    name="KMS alerts",
    enabled_events=[
        "external_key.failed",
        "external_key.recovered",
    ],
)
```

Store the `signing_secret` from the `create` response securely; it arrives alongside the endpoint's `id` and other fields.